For Claude Tag Bundles, which give Claude access to things such as repositories, Claude Tag read-only mode blocks only part of what people can do. Manually attaching or detaching a Bundle is refused. Some other Bundle changes go through, including edits to what a Bundle holds. As a result, people can still widen Claude's access while the mode is on. This applies to Claude Enterprise organizations, the only ones with access to the beta Claude Tag API.